**Do Claude Tag scheduled jobs need their own credentials or GitHub setup?**

*"I want a nightly job that checks pull requests in our repo. I'm expecting to create a service account or a separate token for unattended runs, like I would for cron. Where does that go?"*

You don't need a separate setup. A scheduled job in Claude Tag uses the connections of the Slack channel it belongs to, exactly as a request someone types to Claude there would. For a repository on github.com, the job goes through the GitHub connection your admin already configured for interactive work. So the access available to the nightly job matches what Claude has when you mention it in that channel during the day.